The README of the Clinical Trial Protocol skill in anthropics/healthcare marks five items as required before proceeding with a clinical study:

- Biostatistician review and sample size validation
- An FDA Pre-Submission meeting
- IRB review and approval
- Engagement of a clinical expert and regulatory consultant
- Legal review of the protocol and informed consent

The skill's generated protocols are preliminary and replace none of these items.